**What exactly is KoalaFix, and is it meant for a company of our size?**

KoalaFix is a connector in the Claude marketplace that gives a software team one shared memory across the AI tools it uses. Its tagline is "One memory for every AI tool on your team." The target is a team that works with more than one AI tool, for example one where some developers use Claude Code and others use a different assistant. On size, the listing is specific: KoalaFix is built for software teams of 3 to 15 people. A six-person engineering group falls inside that range, while a lone developer or a department of forty falls outside it.